Some Rust programs stream a Claude request without displaying any partial text. One case is a request with `max_tokens` above 21,333, which is streamed because the non-streaming `create()` fails before sending under the default timeout. When only the finished result matters, the Claude API Rust SDK lets the code leave out the loop over events and go straight to `final_message()`.

```rust
let params = params.max_tokens(64000);
let mut stream = client.messages().create_stream(params).accumulate().await?;
let message = stream.final_message().await?;
println!("\n{} output tokens", message.usage.output_tokens);
```